**What a listed API key tells you**

Timestamps for a listed key sit in `created_at` and `expires_at`, and its creator sits in `created_by`, an object with an `id` and a `type`. A label such as `"Developer Key"` is in `name`, and an identifier such as `apikey_01BcDeFgHjKmNpQrStUvWxYz` is in `id`. The remaining fields are `key_type`, `partial_key_hint`, `principal`, `scope`, `status` and `type` (set to `"api_key"`). These eleven fields make up the entry in `data` in the example response for List API Keys, `GET /v1/organizations/api_keys`, in the Claude API.